Installing a plugin from the Claude Code command line won't put it on your claude.ai account, which is where chat and Cowork read their plugins from. To have a plugin on the account and in Claude Code, install it on the account side, for example by adding it from the directory on claude.ai. Claude Code picks it up when the next session starts, and it shows there as a synced plugin.